# How to give Chat in Claude Desktop on 3P access to a folder or file

Chat in Claude Desktop on third-party (3P) is a conversational surface for quick questions and drafting that runs against an organization's configured inference provider. Claude can't ask for a folder partway through a chat. The tool for requesting folder access is removed from Chat, and the app turns down folder grants to a Chat conversation even when the request arrives through an internal interface. Folders reach Chat through a project.

**To share a folder**

1. Add the folder to the project in Claude Desktop.
2. Start a new conversation inside that project.
3. Ask Claude about the contents. It can list and read the files, but it can't change them.

Two kinds of folder have to be added to the project a second time before Chat can read them: a folder that an import put on the project, and a folder that was already on the project before Chat was able to read folders.

**To share individual files**

In Claude Desktop 20.3155.0 or later, you can add files on the project's page. The app creates a folder under `~/Claude/Projects/`, stores the files there, and adds that folder to the project.

**When an administrator restricts folders**

If the administrator has set `allowedWorkspaceFolders`, that list also limits which of the project's folders Claude reads. The list affects added files too. When it doesn't allow the folder under `~/Claude/Projects/`, Claude Desktop 20.24353.0 or later keeps the files in a folder that is on the list.